A delivery manager saw a passing result for a migrated module last week. Since then a developer has changed the code. He wonders whether a new check will simply repeat the old result, and whether a pass means the sign-off is complete.

In the Code Modernization plugin for Claude Code, the proof gives each module a verdict of PROVEN, PARTLY PROVEN or NOT PROVEN. Every verdict is computed again from current evidence each time, and none is carried over from an earlier run. Running `modernize-verify <name>` again, with `<name>` as the system's label, therefore judges the module on what the evidence shows now.

A pass does not close the human items. Open questions, exit criteria and the sign-off are listed as waiting for a person and are never ticked automatically.